A seller whose Amazon sales have fallen can ask Claude for a diagnosis of the cause along with safe next steps. The Amazon Selling Partner plugin, a beta listing on the Claude marketplace that links Seller Central to Claude, describes a slash command for this as "Diagnose why your Amazon sales dropped and get safe next steps". That command is `/sp-sales-drop`.